claude.ai and Claude Console sign-in options appearing in place of the **Cloud gateway** screen suggest that the Claude for Government managed settings did not reach Claude Code (early access in Claude for Government). There are four likely reasons: the settings sit at the wrong path, a Windows value is under `HKEY_CURRENT_USER` or has another name, a key is misspelled, or Claude Code was already running. Check the location for the operating system, then exit and restart Claude Code. As Windows machine policy, the value is a `REG_SZ` named `Settings` under `HKLM\SOFTWARE\Policies\ClaudeCode`.